A network engineer named Ruth moved a team's Ubuntu laptops to the self-contained Claude Desktop build last week. Her firewall logs still show the laptops trying `downloads.claude.ai` whenever `apt` runs.

One step of the switch is missing. Moving Claude Desktop on third-party (3P) on Linux from the standard package to the offline package, which has its components built in, goes like this:

1. Choose an offline package whose version is the same as the installed version or newer.
2. Install it with the offline install steps, which include checking the signature and running `sudo apt install ./claude-desktop-offline.deb`.
3. Remove Anthropic's apt repository. If it stays, `apt` keeps contacting `downloads.claude.ai`.

Ruth finishes the third step on each laptop:

```bash
sudo rm -f /etc/apt/sources.list.d/claude-desktop.list /etc/apt/sources.list.d/claude-desktop.sources /etc/apt/sources.list.d/claude-desktop-updates.sources
```